# How to return a tool result to Claude Sonnet 5.5 when thinking is on (Python SDK)

With adaptive thinking, Claude Sonnet 5.5 can reason before it asks for a tool, and the response then carries thinking blocks alongside a `tool_use` block, which is Claude's request to run a tool. These steps send the tool's output back through the Claude API.

**1. Run the tool.** Find the `tool_use` block and call your own function with its input. Here `response` is Claude's first reply to `question`, and `weather` is a local function that returns a dictionary.

```python
import json

tool_block = [b for b in response.content if b.type == "tool_use"][0]
tool_result = weather(tool_block.input["location"])
```

**2. Wrap the output in a user turn.** The `tool_use_id` is the `id` of the `tool_use` block.

```python
tool_result_turn = {
    "role": "user",
    "content": [
        {
            "type": "tool_result",
            "tool_use_id": tool_block.id,
            "content": json.dumps(tool_result),
        }
    ],
}
```

**3. Build the follow-up history from three turns.** The original question comes first, unedited. The assistant turn follows with every block in its original order. The tool result is last.

```python
messages = [
    {"role": "user", "content": question},
    {"role": "assistant", "content": response.content},
    tool_result_turn,
]
```

Passing `response.content` whole keeps `thinking` blocks with their signatures, and it also keeps `redacted_thinking` blocks, which belong in the history even though their content is not human readable. In the Claude Cookbook's Claude Sonnet 5.5 run, a request with this full replay finished with `stop_reason=end_turn`.

**4. Expect thinking in later turns too.** Claude Sonnet 5.5 may reason again after reading a tool result or between tool calls, which is called interleaved thinking and needs no beta header. It may also skip that reasoning. Code should accept thinking blocks in any assistant turn and send each earlier block back unchanged.